# Decision guide: fixing a remote MCP server from `/mcp` in Claude Code

The `/mcp` panel in Claude Code gives each Model Context Protocol (MCP) server a menu. The right action depends on the situation, and several actions affect the discovery cache, the saved tool list for remote HTTP and SSE servers in v2.1.221 or later.

**You want a `cached` server connected now.** Choose **Reconnect**. The server connects and its cache entry is kept.

**You want the tool list fetched from the server.** The cache entry has to be discarded. **Disable** and **Clear authentication** both discard it, and so does **Reconnect** on a connected or failed server. The following connection then asks the server for its tools.

**You signed in and the connection still fails.** Read the message printed after the attempt. When the failure has an HTTP status or transport error code, the message contains that code and the origin of the server's URL, for example `https://mcp.example.com`, with the port if the URL names one. The path and query are always left out. For servers in local, project, or user scope, or in managed MCP configuration, the host is shown as written, so `${VAR}` stays unexpanded. A failure with no status or code shows the error text and no origin.

**You signed in, but another project asks again.** Check `/mcp` or `claude mcp list` for a warning that the same name is defined in more than one scope with different endpoints. Claude Code stores OAuth sign-ins per endpoint, so a project that loads a different definition needs its own sign-in. The warning quotes each endpoint with `${VAR}` references unexpanded. Keep one definition and remove the rest:

```bash
claude mcp remove <name> --scope <scope>
```